Consider a self-hosted Claude Managed Agents stack that runs under a custom project name and adds `docker-compose.egress.yml` to the base file. Before restoring a backup with Docker Compose, its operator sets two variables in the restore terminal. The project name is exported as `COMPOSE_PROJECT_NAME`. The files, the base `docker-compose.yml` among them, go in `COMPOSE_FILE`: `export COMPOSE_FILE=docker-compose.yml:docker-compose.egress.yml`. If the stack also had a `docker-compose.override.yml`, that file would belong in the list too.